**Updating encryption, storage, or both for a Google-managed project**

When only the customer-managed encryption key control of a Google-managed project needs to change, the update request carries `cmek` alone, and the storage control is kept as it was. When only the customer-owned storage control needs to change, the request carries `storage` alone. Both can also go in one request. These parameters, typed `BetaGoogleManagedProjectCMEKControlParams` and `BetaGoogleManagedProjectStorageControlParams`, belong to the Claude API's beta endpoint Update Google-Managed Project Data Controls.